`BetaTool` is the custom tool definition in the Claude beta Messages API. It requires a `name` of 1 to 128 characters matching `^[a-zA-Z0-9_-]{1,128}$`, which is how the model calls the tool in `tool_use` blocks, and an `input_schema`, a JSON schema with `type: "object"` plus optional `properties` and `required`. The tool's own `type` may be set to `"custom"` or omitted, and `input_examples` and `cache_control` are among its optional fields.

```json
{
  "type": "custom",
  "name": "get_weather",
  "input_schema": {
    "type": "object",
    "properties": {"city": {"type": "string"}},
    "required": ["city"]
  },
  "input_examples": [{"city": "Lisbon"}]
}
```